A weekly coverage metric at a lab-data charting tool says too much Claude usage belongs to no customer, even though every code path has passed testing. The tool runs code execution heavily.

The metric comes from the usage endpoint of the Usage and Cost Analytics API (beta), called with `group_by[]=user_profile_id`. This works on the Claude API and Claude Models on Google Cloud (Anthropic managed). User profiles are `uprof_` records that attribute requests to end customers, and unattributed usage lands in a row whose `user_profile_id` is `null`. That row also counts usage that isn't a request, such as code execution container time. To separate it out, also group by `product` and ignore rows whose `product` is `null`.

A report with only a `null` row might be leaving out the user profiles. In that case, use other checks: your own logs, malformed-ID tests, the Console Logs page, or your account team.